Whether an organization is verified decides how a request for "mythos" or "mythos 5.2" is handled on the Claude API. Without verification, the right choice is `claude-fable-5-2` (Claude Fable 5.2), because the Mythos 5.2 model is open to verified organizations only. With verification, either phrasing maps to `claude-mythos-5-2`, the identifier of Claude Mythos 5.2.